A developer at a small tutoring company is building a mobile app in Flutter and wants students and tutors to talk over live video inside screens the company designs itself. She works with Claude and wonders whether any ready-made guidance covers this combination.

The partner-built Zoom plugin in the GitHub repository anthropics/knowledge-work-plugins contains a skill for it, named zoom-video-sdk-flutter. The skill is meant for Flutter apps that build custom real-time video session experiences with the Zoom Video SDK. It covers four areas: the `flutter_zoom_videosdk` package, event-driven architecture, session lifecycle handling, and mobile platform integration patterns. Its file is `partner-built/zoom-plugin/skills/video-sdk/flutter/SKILL.md`, and the plugin's README says to install the plugin directory as a local Claude plugin.